A solar installer's quoting tool lets staff choose among four Claude models, all through one shared request builder. That builder adds `thinking: {"type": "enabled", "budget_tokens": 8000}` every time. Two of the four choices work, and two return a 400 error.

All four models have thinking off by default, so they think only when the Messages API request sets `thinking`. They differ in what they accept:

- Claude Opus 4.6 (`claude-opus-4-6`) and Claude Sonnet 4.6 (`claude-sonnet-4-6`) take either adaptive thinking or legacy manual extended thinking, the `enabled` form with a token budget.
- Claude Opus 4.8 (`claude-opus-4-8`) and Claude Opus 4.7 (`claude-opus-4-7`) take adaptive thinking only and return a 400 error for `type: enabled` with `budget_tokens`.

Adaptive thinking, where Claude determines when and how much to think, works on all four. The builder can send this instead:

```json
"thinking": {"type": "adaptive"}
```